**Q: How do I know how current the Claude per-user usage numbers are? One call even returned an empty list.**

Check `data_refreshed_at` in the response of the legacy `GET /v1/organizations/analytics/user_usage_report` endpoint. It is the RFC 3339 timestamp of the export your response was served from, and it acts as a watermark: data beyond that moment is incomplete. For stable results, set the `ending_at` parameter to that value or earlier.

For the empty response, look at whether `data_refreshed_at` was null. A null there means no export yet covers any part of the requested range, and `data` is empty in that case. The report is available on a Claude Enterprise plan with an API key that has the `read:analytics` scope.